**How do I recover from `resumption_token_unusable`?**

Experienced with the beta Claude Messages API, but this one is new to me. HTTP 400, `resumption_token_unusable`. How do I get the conversation moving again?

**Answer:** The code means that the request could not continue from `resumption.token`. To start a new turn, remove two things from the request: the token, and the blocks you appended. If you are working on a Thread, create a new Thread instead.

Don't confuse it with two neighbors. `resumption_token_invalid` (HTTP 400) covers a token that is malformed or was not issued by Anthropic. `resumption_token_check_unavailable` (HTTP 529) means the server temporarily cannot check the token, which stays usable, so in that case you send the same request again.